**Running an app on a simulator in the cloud**

A QA tester at a ticketing company wants to exercise the team's Expo app on both iOS and Android without setting up simulators on her own laptop. She has an old note with some commands in it, but she isn't sure they are still correct.

The Expo plugin in the Claude marketplace on claude.com includes eas-simulator. The listing describes the skill as a way to run and control a user's app on a remote iOS or Android simulator hosted on EAS cloud, and it labels this "EAS service (paid)".

The skill's description also carries an instruction that addresses her doubt. It should be read before running any commands of this form:

```
eas simulator:*
```

The stated reason is that the skill holds the current syntax for them. She should therefore rely on eas-simulator for the syntax instead of her old note.